**How should we plan certificates now so that swapping our CA later is still possible? We serve one Claude Enterprise MCP tunnel from a pair of clusters.**

Use your own certificate authority (CA) and share it between the clusters. An MCP tunnel in Claude Enterprise holds at most two CAs, and each install of the tunnel stack that uses a setup token adds a CA of its own. Two such installs take both places, so a replacement CA has nowhere to go. With one shared CA of your own, the second place stays free for the replacement.

Sharing affects revocation too. When a CA is revoked, requests fail immediately on any install that still uses it, until an Owner adds it again or you replace it.